**Q: We've got the OAuth flow working on our HTTP MCP server. Is the security guidance just recommended reading, and what does it cover?**

It is binding. Implementations of the Model Context Protocol (MCP) authorization specification, version 2026-07-28, MUST follow the normative requirements in its Security Considerations. Those requirements cover:

- token audience binding and validation
- token theft
- communication security
- authorization code protection
- mix-up and confused deputy attacks
- open redirection
- Client ID Metadata Document security

Authorization itself is OPTIONAL for MCP implementations, but once you implement this specification, the security requirements come with it. A working token exchange alone does not make an implementation conforming.